The `anthropic_beta_deployment` data source in the Anthropic Terraform provider (public beta) returns six descriptive read-only attributes for a Claude Managed Agents deployment: `id` (its unique identifier), `name` (a human-readable name), `description` (what the deployment does), `created_at`, `updated_at` and `metadata`. The `metadata` attribute is a Map of String with arbitrary key-value pairs, limited to a maximum of 16 pairs.

```hcl
output "deployment_name" {
  value = data.anthropic_beta_deployment.example.name
}
```